Upgrading a wedding-speech drafting tool from Claude Opus 5.5 to Claude Opus 5.6 looks like a one-line change. The tool quietly polishes earlier messages between turns, though, and the team asks whether their particular account might be spared the error that edited history can cause.

No account is exempt. The preserved-thinking check, which rejects a thinking block when the system prompt, tool list or an earlier message changed after it was produced, runs on every account for four models: Claude Fable 5.2, Claude Mythos 5.2, Claude Opus 5.6 and Claude Sonnet 5.6. On Claude Opus 5.5, with `prefix_mismatch_behavior` unset, the 400 is only possible, which can explain why the edits went unnoticed.

Before upgrading, the team should stop the tool from rewriting history. A conversation that still gets the "bound to a different conversation" 400 needs its thinking blocks stripped, or a resend with `thinking.block_binding.prefix_mismatch_behavior: "drop_block"` under beta `thinking-binding-controls-2026-08-01`.